`environments.HandleItemOptions` tells the Anthropic Go SDK's self-hosted managed-agents worker which already-claimed work item `worker.HandleItem` should process. Fields left empty fall back to four environment variables: `ANTHROPIC_WORK_ID`, `ANTHROPIC_ENVIRONMENT_ID`, `ANTHROPIC_SESSION_ID` and `ANTHROPIC_ENVIRONMENT_KEY`. The command `ant beta:worker poll --on-work` sets these, so with them in place the fields can stay blank:

```go
worker.HandleItem(ctx, environments.HandleItemOptions{})
```